Peer multiples and an implied valuation are the elements of the trading comparables analysis available through the Daloopa plugin in the Claude marketplace. The skill that performs this analysis is named `comps`. Two neighbouring skills in the plugin do different work: `comp-sheet` builds an industry comp sheet Excel model, and `dcf` handles discounted cash flow valuation.